**How can I read the tags on one of our organization's Claude projects through an API?**

Use the Get Project Tags endpoint of the Claude Admin API. It is a `GET` request to `/v1/organizations/apps/projects/{claude_project_id}/tags`, where `{claude_project_id}` is replaced by the ID of the project you want to inspect. The response is a `BetaProjectTags` object whose `tags` field holds that project's tags.

Two limits apply. Not every project can have tags, so don't assume the concept covers all of your projects. Also, the Admin API for project tags is in beta for eligible Claude Enterprise organizations, so your organization needs access, and each request needs the header `anthropic-beta: ce-project-tags-2026-10-09` and an organization-level Admin API key with the `read:project_tags` scope.